**Q: We've never set up the portfolio tracker in Anthropic's `ip-legal` plugin, so there's no register file yet. How does it get built, and could we redo it later?**

That is the job of Mode 1, called Initialise, in the `/ip-legal:portfolio` skill from the claude-for-legal repository. It runs when no register exists, and you can run it again with `--rebuild`.

Initialisation has three steps. First, the skill determines where the portfolio data will come from, beginning by reading `~/.claude/plugins/config/claude-for-legal/ip-legal/CLAUDE.md`; the data may come from a connected IP management system, a spreadsheet export or an interactive walkthrough. Second, it computes deadlines for each asset. Third, it writes the register file, `portfolio.yaml`, at the config path and shows a summary.